**Reviewing someone else's `anthropic` Python SDK 1.x upgrade. Their PR still has matches for old patterns. Reject, or can some stay?**

Some can stay, provided each one comes with a reason. Re-running the searches for 0.x patterns over the upgraded code is part of verification, and every surviving hit has to be explained. Typical valid explanations:

- `httpx` is used for something unrelated to the SDK (objects passed to or received from the SDK come from `httpx2` on 1.x).
- The match is a `Raw*` name.
- `output_format=Model` appears on a helper, as in:

```python
client.beta.messages.parse(..., output_format=Order)
```

Ask the author to list the remaining hits with their reasons in the upgrade report. A hit that nobody can justify should be treated as a missed edit.